**Before I build my own fan-out orchestrator: my research job pulls from a long list of sources, first gathering and then comparing. Does Claude Managed Agents have something for that shape of work?**

It does, and the feature is called dynamic workflows. With it, your agent runs many agents in phases, and the whole job executes as a background workflow run. A job that gathers material in one stage and compares it in the next matches that phased structure. The feature fits work that is wide, such as many sources or hundreds of documents.

You switch it on in the agent's `multiagent` setting with `workflows: {type: "enabled"}`, then add a line to the system prompt that tells the agent when to start a run.